Aisha is a data analyst writing her first MCP server, a program that gives Claude tools, so that store managers can ask for sales reports. She wants friendlier failure text and has been searching her project for a settings file where that wording would go.

The wording goes in her own code. In version 2 of the MCP Python SDK, each tool is a Python function, and the tool's error messages are written inside that function, using the SDK's `ToolError` exception:

```python
from mcp.server.mcpserver.exceptions import ToolError

@mcp.tool()
async def sales_report(month: int) -> dict[str, Any]:
    if month < 1 or month > 12:
        raise ToolError(
            f"{month} is not a month. "
            "Use a number from 1 to 12."
        )
    ...
```

The message sits in the body of `sales_report`, beside the check that detects the problem. Aisha's other tools are functions too, and each one holds its own messages.